A QA analyst comparing answers in the desk_agent eval of Anthropic's claude-cookbooks repository notices an estimate that lists one part twice and includes a part from an area the appraiser never confirmed. He asks whether the shop's total can simply be accepted.

It cannot. Step 9.4 of the invented Acme Insurance manual re-prices every estimate line against Appendix A, the parts catalogue, and never uses the shop's billed figures as is. A catalogue line whose Appendix A area is not among the areas the appraiser confirmed is not loss-related and is removed in full under EXCL-04. The Area column is read exactly as printed, and LH or RH in a part name does not change it. Lines without a catalogue number (refinish, paint and materials, sublet, aftermarket) have no area and are never removed this way. A catalogue number is paid once per claim, so the later duplicate goes.